A script for a car-wash loyalty app tries to refer to a mounted repository by its GitHub address when sending an update, and the author wonders what handle the platform expects.

Claude Managed Agents identifies the repository by a resource ID. Every resource attached to a session, such as a cloned GitHub repository, has an `id` that looks like `sesrsc_01ABC...`, and updates such as token rotation use that value. The field is named `ID` in the C# and Go SDKs.

There are two ways to obtain it. The `id` comes back when the session is created, so the script can store it then. If it was not saved, `GET /v1/sessions/{session_id}/resources` returns it later. In Python:

```python
listed = client.beta.sessions.resources.list(session.id)
print(listed.data[0].id)  # "sesrsc_01ABC..."
```

GitHub access is in beta and requires the header `managed-agents-2026-04-01`.